In the middle of upgrading a project, a backend developer wants to see what changed in the newest version of Python. He wants a fast answer from the live web and would rather type a short command than compose a full request.

Nimble, a web data plugin in the Claude marketplace, offers a `/search` command for quick web lookups. He types the command and follows it with what he wants to find:

```
/search latest Python release notes
```

The command is an additional route to searching. With Nimble installed, he could also ask Claude in a plain sentence to search the web, in the manner of "search for recent funding rounds in AI startups".